**Q: Should I add our internal MCP hostnames to `NO_PROXY` so the Claude Enterprise MCP tunnel doesn't send that traffic through the corporate forward proxy?**

You don't need `NO_PROXY` at all. In the tunnel stack, connections to Anthropic are the only ones that use the forward proxy, so traffic to your internal MCP servers needs no exclusion.

The single variable to set is `HTTPS_PROXY`, given to the setup component and the tunnel client. Despite the variable's name, its value begins with `http://`:

```yaml
- {name: HTTPS_PROXY, value: "http://proxy.example.corp:3128"}
```

Leave `HTTP_PROXY` unset. If your network has no forward proxy, skip these values entirely.